**Three ways to get the missing `tool_result` error**

*Claude called `web_fetch` and two of my tools. One is slow, so I returned the fast one's result first. Rejected. What are the rules?*

Every client `tool_use` block (a call your code must run) needs its answer in the very next message. In a Claude API turn that mixes server and client tools, the follow-up user message is rejected if it answers only some of the `tool_use` IDs, as yours did, if it places other content before the results, or if it has no `tool_result` blocks at all:

```text
`tool_use` ids were found without `tool_result` blocks immediately after: toolu_01PjgRJLbXrXEMZwDNYLnBqk. Each `tool_use` block must have a corresponding `tool_result` block in the next message.
```

This failure comes earlier than the error about an unresolved server tool call. Wait for both tools, then send all results together with nothing else.